Jonas generates short product blurbs for an online tea shop and wants to store one thing per request: the finished answer. At present he collects every piece of text that arrives and tries to work out which part was the last.

With `ClaudeSDKClient` in the Python Agent SDK, the final answer is available on the `ResultMessage`, the message that ends a response. In the `receive_response()` loop he checks `isinstance(message, ResultMessage) and message.subtype == "success"` and then reads `message.result`:

```python
import asyncio
from claude_agent_sdk import ClaudeSDKClient, ResultMessage


async def main():
    async with ClaudeSDKClient() as client:
        await client.query("Write a one-sentence blurb for a smoky black tea")
        async for message in client.receive_response():
            if isinstance(message, ResultMessage) and message.subtype == "success":
                print(message.result)


asyncio.run(main())
```

`ResultMessage` is a dataclass, so its fields are read as attributes. No `break` is needed after printing, since `receive_response()` stops once it has delivered the `ResultMessage`.